**Authenticating a Skill deletion on Microsoft Foundry**

*I'm porting a cleanup script from the Claude API to Microsoft Foundry. It deletes Skills using `Authorization: Bearer` with my key. What do I change?*

Change the URL and the authentication header. On Microsoft Foundry, the Delete Skill request authenticates with an `api-key` header that holds your Foundry API key, and it goes to your Foundry resource's hostname:

```bash
curl https://$ANTHROPIC_FOUNDRY_RESOURCE.services.ai.azure.com/anthropic/v1/skills/$SKILL_ID \
    -X DELETE \
    -H 'anthropic-version: 2026-10-21' \
    -H "api-key: $ANTHROPIC_FOUNDRY_API_KEY"
```

`ANTHROPIC_FOUNDRY_RESOURCE` supplies the part of the hostname before `.services.ai.azure.com`. The path also gains an `/anthropic` prefix ahead of `/v1/skills/$SKILL_ID`. The `DELETE` method and the `anthropic-version: 2026-10-21` header stay as they are in the Claude API version of the call.